When a developer has built a good `.claude` directory for Claude Code, sharing it by hand means that teammates copy files between machines and hope the copies stay in sync. Claude Code solves this by packaging the setup as a plugin. Skills, subagents, hooks, MCP server configs and extras such as themes, background monitors and language server protocol servers all go into one versioned unit, and each teammate installs that unit instead of pasting files around.